**Q: I'm writing a pre-rollout checklist for letting agents search and read the web on self-hosted Claude Managed Agents. What needs verifying before I touch any config?**

Put two items ahead of the settings change.

1. **Provider support.** The `web_search` and `web_fetch` tools run through your inference provider, so check that the provider supports the web tools you need.
2. **Gateway behavior, if you use a model gateway.** Ask the gateway's owner to confirm that it forwards both tool definitions unchanged to a provider that runs them. Should the gateway reject them, every turn fails for agents with the default toolset.

With those settled, set `enabled: true` under `web_tools` in the settings file and apply the change. From then on, queries and URLs can carry session text to the provider's search service and to the sites that agents read.